An electrolyte-drink company's designer keeps hand-correcting corner shapes and hover effects after Claude Sonnet 5 generates each landing page from a two-line request. The corrections belong in the brief, because Claude Sonnet 5 follows explicit design specs precisely and a detailed brief replaces its default look.

Anthropic's example brief, written for a supplement brand called AEFRM, shows the level of detail. It orders the page as hero, benefit grid, formulation or ingredients section, and call to action (CTA), names Alumni Sans SC as the font for sub texts, and sets button hover to `transition: all 160ms ease out`. It also includes these lines:

```text
Use 4px corner radius consistently across cards, buttons, inputs, and media frames.

Color palette should stay within this range:
#E9ECEC, #C9D2D4, #8C9A9E, #44545B, #11171B.
```

The designer writes the same kind of brief with the drink brand's own radius, font, section order and hex colors.